A graduating third-year student tells his professor he would happily answer questions from the second-year taking over his consumer protection case. The professor also has doubts about how another student handled a file, and she suspects the start of next term will be crowded with filings. The `/semester-handoff` skill in Anthropic's claude-for-legal legal-clinic plugin gives these observations a place in its cohort summary, under "Notes for professor". That section records any case that raised concern about student performance, flagged for closer supervision; any case where the outgoing student is willing to stay on consult; and patterns across handoffs. The template's example of a pattern reads: "three of six cases have active deadlines in first 14 days; consider front-loading ramp exercises on those practice areas". Ramp refers to `/ramp`, the skill that onboards the new cohort.